"Transfer ownership" changes who owns a project in Claude Security (beta, Enterprise plans). The owner, or someone with "Manage all projects," clicks "Share," opens the role menu next to the new owner's name, and clicks "Transfer ownership." This is useful after the move from the earlier version. A move normally keeps the owner and the sharing, but when the owner had already left the organization, the project went to someone it was shared with or to an organization owner.